A film-festival scheduling assistant on Claude Opus 5.5 reads venue calendars from a remote server through the MCP connector. Its developer has checked off every good habit: assistant turns go back unmodified, `system` and `tools` are built once, and updates are appended. She is ready to declare the app safe from errors caused by changed history, but one step remains.

Claude Opus 5.5 has preserved thinking, so returned thinking blocks undergo a prefix check against the `system` prompt, tools, and messages that preceded them. For applications that use the MCP connector, the append-only habits are not enough to count as unaffected. The code must also pin each MCP server's tool list. That applies server by server, so if the assistant later connects a ticketing server too, its tool list needs pinning as well as the calendar server's.